**Q: I just became Primary Owner of our Enterprise plan and I'm still finding my way around. How do I get to the Claude Code stats?**

On Team and Enterprise plans, Claude Code analytics are a few clicks away:

1. Log in with your Owner or Primary Owner account.
2. Click your initials or name in the lower left corner.
3. Go to **Analytics > Claude Code**, which is at claude.ai/analytics/claude-code.
4. Select the "Usage" tab or the "Value" tab.

The Usage tab holds activity metrics such as lines of code accepted, and the Value tab summarizes usage and cost data. Since you're on Enterprise, check your seat: access requires a Chat + Claude Code seat on usage-based plans or a Premium seat on seat-based plans.